A pub-quiz generator opens each of Claude's replies with "Question 1:" so that the list starts right away. Claude Haiku 5.5 refused the request with a 400 error. Remembering that the trick worked on Claude Haiku 4.5 when reasoning was off, the developer disabled thinking and tried again, with the same result.

The technique is called a prefill: a final assistant turn in `messages` that the model continues. Claude Haiku 4.5 accepts one when thinking is off. Claude Haiku 5.5 rejects it whether thinking is on or off, so `thinking: {"type": "disabled"}` doesn't help. The Messages API request should end with a user turn:

```json
{
  "model": "claude-haiku-5-5",
  "max_tokens": 16000,
  "messages": [
    { "role": "user", "content": "Write ten geography quiz questions, starting with 'Question 1:'." }
  ]
}
```

Where the output format has to be fixed, structured outputs replace the prefill.